# Code review: scripts around Claude Code background sessions

A teammate submitted two snippets for work with Claude Code agent view (research preview), the `claude agents` screen that lists background sessions.

```bash
# Status check, run from an ordinary shell
cat ~/.claude/jobs/*/state.json

# Run by each background session during its task
npm test > /tmp/results.txt
```

**Comment 1: don't parse `state.json`.** The file `~/.claude/jobs/<id>/state.json` does contain the per-session state that agent view shows, but it is not a stable interface. Read that state through `claude agents --json`, and add `--all` to include completed background sessions.

**Comment 2: the output path is shared.** Parallel sessions would all write to `/tmp/results.txt`. Every background session has `CLAUDE_JOB_DIR` set to its own `~/.claude/jobs/<id>` directory, so `$CLAUDE_JOB_DIR/tmp` gives each session's shell commands a separate place for temporary files.

**Comment 3: know the scratch directory's rules.** When Claude uses its `Write` or `Edit` tool under `~/.claude/jobs/<id>/tmp/`, no permission prompt appears. The directory is removed when the session is deleted, so copy out any result you want to keep before deleting.

**Comment 4: add a supervisor check.** The supervisor is the background service that runs these sessions. `claude daemon status` reports whether it is reachable, along with its process ID and version, the socket directory, and how many background sessions are live, all without reading files directly.

The revised version:

```bash
# Status check
claude daemon status
claude agents --json --all

# Inside a background session
npm test > "$CLAUDE_JOB_DIR/tmp/results.txt"
```